The morning-note skill, which drafts analysts' morning meeting notes in Anthropic's anthropics/financial-services repository, includes advice on handling mistakes. Its instruction reads: "If you're wrong, own it in the next morning note". The reason it gives is that credibility matters more than being right every time, so a call that turned out badly is acknowledged in the following note.